Kenji has checked the address three times, yet his request for the company's list of Claude integrations keeps returning 404, as though he had mistyped it. His HTTP client sends his key and a version header and nothing else.

The address, `GET /v1/organizations/connectors` (List Connectors in the Claude API, which lists the remote MCP servers an organization has added), is correct. The beta header is missing, and a request without it returns 404 exactly as if the endpoint did not exist. He sends three headers:

```
anthropic-version: 2026-10-21
anthropic-beta: ce-connectors-2026-09-16
Authorization: Bearer $ANTHROPIC_API_KEY
```

An Admin API key with the `read:connectors` or `read:org_audit` scope is accepted. Kenji's company is a Claude Enterprise organization, which the beta Connectors API requires; Claude Platform (Claude Console) organizations and organizations with HIPAA readiness enabled do not have it.